# MCP Inspector V2 working group

Inspector V2 is an active working group of the Model Context Protocol (MCP). Its focus is a new web-based MCP inspector that has a shared core across Web, CLI, and TUI. Cliff Hall (GitHub `cliffhall`), Ola Hungerford (`olaservo`), and Bob Dickinson (`BobDickinson`) lead the group, whose Discord channel is `#inspector-v2-wg`.